**Telling Claude what a tool returns**

Code that parses a tool's output needs to know the format in advance. When Claude writes a script that calls your tools and the code execution tool runs it in a container, the place to supply that format is each tool's description. For a timesheet lookup named `get_employee_hours`, the text reads:

```
Returns one engineer's hours for the month as JSON: {"name": str, "billable_hours": float, "utilization": float 0-1}
```

Spelling out the result's shape this way is one of the four changes needed to turn on programmatic tool calling on the Claude API.